**Code review: the `Hub` message methods**

Under review is the Python `Hub` class from the Claude Cookbook recipe "Multi-agent teams under latency pressure and budgets". A `Hub` is one run's shared state for a lead agent and its helpers: per-agent inboxes and `asyncio.Event` objects, a `status` dict, task-tool call counts in `usage`, and the run's `log`. Its `new_helper_name` method hands out `helper1`, `helper2` and so on.

```python
def post(self, sender: str, recipients: list[str], content: str) -> list[str]:
    delivered = []
    for rid in recipients:
        if self.status.get(rid) in ("active", "waiting"):  # a finished agent reads nothing
            self.inbox[rid].append({"from": sender, "content": content})
            self.event[rid].set()
            delivered.append(rid)
    return delivered

def drain(self, name: str) -> str:
    msgs, self.inbox[name] = self.inbox[name], []
    self.event[name] = asyncio.Event()
    if not msgs:
        return ""
    body = "\n".join(
        f'<agent-message from="{m["from"]}">\n{m["content"]}\n</agent-message>' for m in msgs
    )
    return f"\n\n[Messages received while you were working:]\n{body}"
```

**Keep the status check in `post`.** Only agents marked "active" or "waiting" get the message, since an agent that has finished will never read it. The return value lists the recipients that really received it, so the caller can tell who was missed.

**`drain` resets two things together.** It swaps the inbox for an empty list and replaces the agent's event with a new one. Each message is wrapped in an `<agent-message from="...">` tag that names the sender, all under a single header. An empty inbox produces an empty string.

**One case is handled by the agent loop rather than by these methods.** The lead may redirect a helper that is about to finish. Before a helper's final text is posted to the lead's inbox, the helper reads any message that reached it while it worked, so the redirect is not lost.